A 700,000-word collection of text would fit within 1M tokens on older Claude models, where a million tokens held about 750k words. The same collection exceeds 1M tokens on newer ones, where that budget covers roughly 555k words or 2.5M Unicode characters. All of these figures are approximations. The cause of the gap is the current tokenizer, which Anthropic introduced with Claude Opus 4.7.